DoorDash co-founder Andy Fang said on "Office Hours with Boris Cherny" that the company was still trying to figure out how to scale its approach of giving small AI experiment teams executive sponsorship. He described what would ideally happen: as success examples crop up, DoorDash would share the written artifacts from them with various leaders, so that people could organically try to adopt the same practices.